A single prompt and a few API calls are all that separate product managers from the experiments and tools they have wished existed, according to the claude.com article "Product development in the agentic era." It recommends that any product manager who has never built an agent make that the first step. The advice comes from Jess Yan, the product manager for Claude Managed Agents.